**Does Azure-hosted Foundry cover Claude Opus 5.6 for classifier refusals? I figured all the recent Opus versions would be in.**

Claude Opus 5.6 isn't listed there. On Microsoft Foundry (hosted on Azure), classifier refusals are available through the Messages API for only five models: Claude Opus 5.5, Claude Opus 5, Claude Sonnet 5.6, Claude Sonnet 5.5 and Claude Haiku 5.5. A classifier refusal is an HTTP 200 response with `stop_reason` set to `refusal`, returned when a safety check declines the request.

The Azure-hosted list also has no Claude Fable or Claude Mythos model. Microsoft Foundry (hosted on Anthropic) is different: its twelve models include Claude Opus 5.6, Claude Fable 5.2, 5.1 and 5, and Claude Mythos 5.2, 5.1 and 5.